**My impression is that Invesco pitches its Claude plugin as covering client relationships and practice building too, not only portfolio decisions. Correct?**

Correct. In the Claude marketplace listing for its Invesco for Advisors plugin, Invesco says "We exist to help you and your clients succeed by solving investing problems", and it reads that phrase broadly. The company gives four examples: making better-informed portfolio decisions, finding clearer ways to navigate changing markets, strengthening client conversations and relationships, and bringing practical thinking to the challenges of building a successful practice. The first two concern portfolios and markets, while the last two are the ones you had in mind, clients and the advisor's own practice. All four are Invesco's account of its own purpose.